**If an app has to be HIPAA ready, does it need to stick with buffered tool inputs on the Claude API?**

No. Fine-grained tool streaming, which delivers tool input fragments without server-side buffering or validation, has a HIPAA status of Eligible on the `/v1/messages` endpoint. Such an app can turn it on like any other: enable streaming on the request and mark the user-defined tool.

```json
{
  "name": "get_weather",
  "description": "Get current weather for a city",
  "eager_input_streaming": true,
  "input_schema": {
    "type": "object",
    "properties": {"city": {"type": "string"}},
    "required": ["city"]
  }
}
```

The usual technical caveat still holds. Since nothing validates the input before it streams, the fragments you accumulate may add up to partial or invalid JSON, so guard the parse.